The maintainer of an open-source weather-data library has two sets of instructions for Claude Code. One describes how she personally likes commit messages written. The other covers this library's release procedure and belongs with the project. Both currently sit in one notes file.

Custom Agent Skills in Claude Code separate them by location. A Skill is a directory containing a `SKILL.md` file, and Claude Code reads custom Skills from two places: `~/.claude/skills/` for personal Skills and `.claude/skills/` for project Skills.

```
~/.claude/skills/commit-style/SKILL.md
.claude/skills/release-procedure/SKILL.md
```

The commit preferences go in the personal folder under the home directory, and the release steps go in the project folder. Skills in Claude Code are filesystem-based, so neither needs an API upload; Claude discovers both and uses them automatically.